**My cleanup job archives every child thread in a Claude Managed Agents session. Should it handle the threads that a workflow run spawns as well?**

No, have it skip them. A workflow run in Claude Managed Agents (beta) is the server executing a program that the primary thread's agent wrote, and the run creates session threads of its own. The server archives those threads itself, so your client has no need to. While the run is open, your client also can't archive them.

You can tell them apart when you list a session's threads: `workflow_run_id` is set on a run's threads and is `null` (`None` in the Python SDK) on all others. Leaving them alone costs you no capacity either, because a workflow run's threads are exempt from the limit of 25 child threads per session.